**A helper function stamps `defer_loading: true` on my whole tools array, and the request now fails. Which tool should I exempt?**

On the Claude API, a request in which every tool has `defer_loading: true` fails with `At least one tool must have defer_loading=false`. The fix is to remove `defer_loading` from at least one tool.

Your helper needs one exemption in any case: the tool search tool. Tool search is what loads deferred tools inline, and it must never be deferred itself. Change the helper so that it skips the tool search tool and applies `defer_loading: true` only to the tools you want loaded later. You may leave other tools undeferred as well, since the requirement is a minimum of one.